The three `workflow_run.status_*` events in Claude Managed Agents (beta) each include `workflow_run_id` and arrive on sessions whose agent has dynamic workflows turned on. `workflow_run.status_running` means the run is running. `workflow_run.status_idle` means it was paused, for instance at the session's budget. `workflow_run.status_ended` means it ended, and adds a `result` whose `type` says how (`Result` and `Type` in C# and Go). Interrupts are an exception: a pause after one might not send the idle event, and a resume after one might not send the running event.